**I'm new to Anthropic's Go SDK and unsure which fields need wrapping when I define a Managed Agents agent. What goes in the params?**

`client.Beta.Agents.New` accepts an `anthropic.BetaAgentNewParams` struct, and its common fields have different shapes. `Name` is an ordinary Go string. `System`, the system prompt, is wrapped with `anthropic.String(...)`. `Model` takes a model config struct. `Tools` is a slice of type `[]anthropic.BetaAgentNewParamsToolUnion`.

```go
params := anthropic.BetaAgentNewParams{
    Name:   "Coding Assistant",
    Model:  anthropic.BetaManagedAgentsModelConfigParams{ID: "claude-opus-5-6"},
    System: anthropic.String("You are a helpful coding assistant."),
    Tools:  tools, // []anthropic.BetaAgentNewParamsToolUnion
}
agent, err := client.Beta.Agents.New(ctx, params)
```

Of the two text fields, only `System` gets the wrapper, and `Name` stays bare. These agent calls for Claude Managed Agents live in the SDK's `Beta` namespace.